`BetaAnalyticsCostOrderBy` is a type in the Claude API's beta organization analytics cost endpoint, `GET /v1/organizations/analytics/cost`, which returns cost in USD across a date range broken out by dimension. The type takes one of three string values: `"amount"`, `"list_amount"` or `"time"`. The API reference writes its definition this way:

```
BetaAnalyticsCostOrderBy = "amount" or "list_amount" or "time"
```